**Is `enabled` on a connector independent of its tool restrictions? I assumed they were two separate settings.**

They are tied together. In the Claude Connectors API (beta, Claude Enterprise only), `enabled` is the owner's on/off switch for the connector. It is false exactly when `tool_policies`, the list of maximum permissions per tool, contains a `*` entry (the connector-wide default) set to `blocked`. A disabled connector therefore looks like this:

```json
"enabled": false,
"tool_policies": [
  {"max_permission": "blocked", "tool_name": "*"}
]
```

Blocking one named tool does not make `enabled` false, and neither does a `*` entry of `ask` or `allow`.